How far does automatic header handling reach when an Anthropic SDK client talks to Claude Managed Agents? The product remains in beta, and its general header, `managed-agents-2026-04-01`, is supplied for the developer on calls through `client.beta.agents`, `client.beta.environments`, `client.beta.sessions`, `client.beta.vaults`, `client.beta.deployments` and `client.beta.deployment_runs`. File calls fall outside that coverage: `client.beta.files` does not add it. Memory store calls receive a different header automatically, `agent-memory-2026-07-22`.